Message threads require consistency from `fallbacks`, the field that turns on the Claude API's server-side fallback beta. Either every request of a thread sends it or none does. Two further behaviors apply inside a thread: a turn that a fallback model wrote isn't stored, and the API might skip a fallback model.